To learn exactly whom a foundation has funded, what amounts it gave and what the money was for, an applicant can read the foundation's 990s, which are public. Anthropic's grant-rfp-writer skill, in the Small Business plugin, ranks this as the highest-signal research a person can do for free in the nonprofit space. Its `opportunity_sources.md` file makes the point under foundation directories, where Candid is the named example.